The Compliance API Activity Feed is where Security posture history lives: it tells what changed, when it changed, and who changed it. Its records are activities, also called events. The feed records one when a person attests to a control (records how the organization stands on a recommended setting), changes an attestation, or clears one. Automatic endings are covered less fully. When an attestation ends on its own, the Activity Feed records an activity only sometimes.